**`TypeError` on `temperature` after upgrading anthropic to 1.x**

Same call worked on 0.x. What changed?

**Answer:** Version 1.x of the `anthropic` Python SDK dropped the sampling parameters `temperature`, `top_p` and `top_k` from its method signatures. Passing any of them raises `TypeError` on `messages.create()`, `messages.stream()` and `messages.parse()`, on the matching `beta.messages` methods, and on `beta.messages.tool_runner()`.

Deleting the argument is the default fix:

```python
# 0.x
client.messages.create(..., model="claude-sonnet-4-6", temperature=0.2)

# 1.x
client.messages.create(..., model="claude-sonnet-4-6")
```

There is one exception. If your code sends API version `2023-06-01`, pins a model that accepts the setting and depends on it, move the value into `extra_body={"temperature": 0.2}`.